**Resource templates let me search an MCP server, right? I want to match something like a glob without listing everything.**

Templates do something narrower: in MCP, resource templates describe the URIs a server accepts. Search and glob matching evaluated by the server is a separate item that the MCP Filesystems Working Group charter plans to investigate, and the charter says explicitly that it goes beyond templates. The aim is to let a client find content without listing every resource and reading each one. Together with scoped listing and directory traversal, the group treats server-side search as covering how a client discovers content on a server.